Difficult debugging and design tasks in Claude Code are cases for a higher reasoning level. Whether there is room to go higher isn't something to guess, because each model has its own default and the session is not necessarily under the maximum. The command for viewing the present level and raising it is `/effort`, one of the first checks when answers seem weaker than usual.